Three follow-up messages later, the tools still haven't returned. A developer building a sales-pipeline assistant connected it to a CRM through an MCP server, got a `401` error, and has been messaging the same session in the hope that it will reconnect.

That approach often works, because a self-hosted Claude Managed Agents server retries most failed MCP connections on each turn. Some failures, though, it never retries. When the problem has been corrected, a message has been sent, and the tools are still missing, the next step is a new session.

The `401` adds a requirement. The new session needs a vault that holds the MCP server's credential, here the one for the CRM's MCP server. The developer stores that credential in a vault, gives the vault to the new session, and continues there.